**Q: `status: "completed"` in a batch request on Claude Platform: allowed? It isn't async, just a label.**

Not allowed. In batch processing, a `tool_result` block can't have a `status` field at all, so the restriction covers `completed` and `failed` just as it covers `running`.

For finished calls you lose nothing. A block with neither `status` nor `is_error` means the same as `completed`, and `is_error: true` means the same as `failed` (its `content` must be text and can't be empty). A successful result in a batch looks like this:

```json
{ "type": "tool_result", "tool_use_id": "toolu_01", "content": "42 rows updated." }
```

Only `status: "running"` makes a tool call async, which means answered right away with the outcome sent later. A batch request therefore can't contain a running result.